**What order should I do things in when moving my Claude API integration from 2023-06-01 to 2026-10-21?**

I was planning to bump the version this sprint and clean up whatever breaks next sprint. Is that reasonable?

**Answer:** Ship the version upgrade and your fixes in one release instead of splitting them. The migration from Claude API version `2023-06-01` to `2026-10-21` has three ordered steps:

1. Switch to `2026-10-21`, either by upgrading your SDK or CLI or by setting the `anthropic-version` header.
2. Update your code for each breaking change that affects you, and make the edits that the new SDK or CLI version requires.
3. Test the integration against `2026-10-21` before releasing.

The switch from step 1 should reach production together with the code changes from step 2.